Checking what a Claude Tag Bundle holds reveals each credential's settings and never the secret fields of its `auth` object. A developer who knows the credential's ID can ask for that one credential, and a developer who doesn't can page through the list. Under `https://api.anthropic.com/v1/organizations/claude_tag/bundles/{bundle_id}`, the first case is `GET /credentials/{credential_id}` and the second is `GET /credentials`. These reads are part of the beta Claude Tag API for Claude Enterprise organizations only.